**Q: With `forceRemoteSettingsRefresh` on, I assume Claude Code keeps checking the server and quits mid-session if it loses contact. True?**

No. The check runs at startup only. As the key is set in the HIPAA settings example in the anthropics/claude-code repository, Claude Code (local mode) exits at startup if it can't fetch fresh server-managed settings. The key doesn't repeat that check once a session is running.

A second limit applies: the check happens only in sessions that fetch server-managed settings. A session that doesn't fetch them isn't subject to it.